`GET`, `HEAD` and `OPTIONS` requests are judged without their body by the decider that approves traffic for the standalone proxy in Anthropic's Sandbox Runtime (srt). The proxy avoids presenting an empty body for judgment and afterwards forwarding the actual one. If such a request has chunked content or a non-zero `Content-Length`, and the decider replies `need_body`, `srt-proxy` sends nothing upstream and refuses with `403`. The deny code for this case is `bodyless_method_body`.